**Is only the late result suspect?**

*With async tools on the Claude API, I scrutinize the result that arrives later. The first response and my other tools I just append as user text for convenience.*

Both habits need to change. All tool output counts as untrusted: a call's first result, its late result (the one that arrives later in the conversation), and the output of every other tool while the call is running. That last group matters because text in another tool's output can look like the running call's result, and Claude sometimes treats it as real.

Placement matters too. Keep tool output inside `tool_result` blocks, not in plain user `text` blocks or a `system` prompt. This lowers the injection risk without removing it, so risky steps still need checks in your own code.